# Measuring a Claude plugin: public listing and Claude Code rollout compared

Measuring is the last step in building and publishing a plugin for Claude: once people have it, the builder finds out whether they use it. A plugin bundles any mix of skills (instructions that teach Claude a workflow), an MCP connector to a server the builder hosts, interactive UI, commands and agents. What can be learned about it differs between a public listing and an internal rollout.

Take first a plugin published in Anthropic's directory, the catalog from which people on Free, Pro, Max, Ultra, Team, and Enterprise plans can add it on claude.ai. Its publisher reads four kinds of figures in the developer portal: installs, versions, run frequency for every skill and MCP server, and error rates. Because run frequency is given per skill and per server, a publisher can tell which pieces of the package run often and which rarely do.

Now take a plugin that an organization has rolled out to its own users of Claude Code, Anthropic's command-line coding tool. Here the measurable quantities are the plugin's cost in context and whether it sees any use. Questions about the plugin across the entire organization are answered by OpenTelemetry events.

Usage is separate from quality. To compare Claude's results with and without a plugin, a builder writes eval cases and runs `claude plugin eval`. Each of those runs is a real model call, counted against the plan's usage or the API bill.